Tines 3B, an enterprise AI platform powered by Claude and listed on the Claude Marketplace, runs software with isolated execution and secure credential handling. It also holds proposed changes apart from production. A change stays separate until it has been both reviewed and approved. The listing groups these properties under the heading "Deploy with confidence."